**Warning about limited HD features before the Zoom SDK starts**

An app built on the Zoom Meeting SDK Web can flag a missing shared-memory setup ahead of SDK initialization. A missing SharedArrayBuffer triggers two console warnings, one about limited HD features and one advising COOP/COEP headers, meaning Cross-Origin-Opener-Policy and Cross-Origin-Embedder-Policy, on the server. A page lacking cross-origin isolation triggers a third.

```javascript
if (typeof SharedArrayBuffer !== 'function') {
  console.warn('SharedArrayBuffer not available. HD features will be limited.');
  console.warn('Enable COOP/COEP headers on your server.');
}

if (!window.crossOriginIsolated) {
  console.warn('Page is not cross-origin isolated.');
}
```

This in-application pattern appears in the SharedArrayBuffer guide of the Zoom plugin.